A real-estate listing tool hands photo review to helper agents. When an unusable image fails in a helper, all of that helper's background work vanishes. The same kind of failure in the main conversation leaves work running. The developer suspects a bug.

The difference is expected behavior in Claude Managed Agents (beta) with async tools, where scripts make each thread's tool calls. The helpers are subagents, each on its own thread. On a subagent's thread, an `exhausted` error (a `session.error` with `retry_status` type `exhausted`) that occurs because the Messages API can't accept an image, a document, a URL, or a file makes the server end the scripts and close their calls. On the primary thread, an error about those inputs is a stop instead. His handler should check which thread reported the error: for a subagent, expect closed calls with `is_error` set to `true`, and for the primary thread, apply stop handling.